`qa_macroeconomic` is the LSEG tool that the `/macro-rates` command of the LSEG Financial Analytics Plugin tells Claude to call for key macro indicators. Four are listed: GDP growth as a quarterly series, CPI/inflation as a monthly series, the unemployment rate as a monthly series, and the policy or central bank rate. To discover which series are available, Claude is told to use wildcard mnemonic patterns, in which `*` is the wildcard, such as `US*GDP*` and `US*CPI*`.